**A colleague told me that whatever is in CLAUDE.md gets loaded into Claude's system prompt, so I don't have to paste it in each time. Is that right?**

Your colleague is right. According to Anthropic's November 2025 guide to CLAUDE.md files, the file becomes part of Claude's system prompt, so every Claude Code conversation starts with that context already loaded. CLAUDE.md is a special configuration file that supplies persistent, project-specific context: your project structure, coding standards and preferred workflows. Since Claude incorporates it into each conversation automatically, you no longer need to explain basic project information again whenever you begin a new one.